**Q: We run self-hosted runners for Claude Code. What is this "Agent Proxy" I keep hearing about, and where does it live?**

The self-hosted Agent Proxy is a separate component, currently in public beta, that sits between your self-hosted runners and the hosts they talk to. You install it on its own Linux VM or run it in a Kubernetes pod, and then point your runners at it. Two kinds of traffic pass through it afterward. Sessions on the runners reach their allowed hosts by way of the proxy, and the proxy also carries the runners' Anthropic API calls, except for runners that register directly or during a proxy rollback. The proxy runs alone, away from the runners. Check its limits before you set it up.